**Code review: dependencies for services moving to Claude Models on Google Cloud (Anthropic managed)**

A pull request updates several services to call Claude Models on Google Cloud (Anthropic managed), the Anthropic-run Claude API reached through a Google Cloud project.

**Java service.** The submitted Maven file has one dependency:

```xml
<dependency>
    <groupId>com.anthropic</groupId>
    <artifactId>anthropic-java</artifactId>
    <version>3.27.0</version>
</dependency>
```

The Java client, `GoogleCloudBackend`, takes two. Add the second:

```xml
<dependency>
    <groupId>com.anthropic</groupId>
    <artifactId>anthropic-java-google-cloud</artifactId>
    <version>3.27.0</version>
</dependency>
```

**Ruby, PHP and Rust services.** The setup scripts read:

```bash
gem install anthropic
composer require anthropic-ai/sdk
cargo add anthropic
```

Each line is incomplete. Use these for `Anthropic::GoogleCloudClient` (Ruby), `Anthropic\GoogleCloud\Client` (PHP) and `google_cloud::Client` (Rust):

```bash
gem install anthropic googleauth
composer require anthropic-ai/sdk google/auth
cargo add anthropic --features google-cloud
cargo add tokio --features macros,rt-multi-thread
```

**C# and Go services.** These lines are correct for `AnthropicGoogleCloudClient` (C#) and `googlecloud.NewClient()` (Go):

```bash
dotnet add package Anthropic.GoogleCloud
go get github.com/anthropics/anthropic-sdk-go/v2/googlecloud
```

**README.** The draft calls the client `AnthropicGoogleCloud` for every service. That name belongs to Python and TypeScript, so list the per-language names above. Mention too that the SDK client is in beta. The paragraph about composing the base URL by hand can be removed, because the client builds it from the project, location and workspace ID, and also resolves Google credentials.

**Smoke test with the `ant` CLI.** Add a step that updates `ant` to the latest version first. A version lacking support disregards the `ANTHROPIC_GOOGLE_CLOUD_*` variables. The test could then hit the Claude API with another configured credential, or end in an authentication error.